When the aim is to find and close an upsell, a cross-sell or additional seats, the recommended opening is usage data showing the value a customer has already received. Beforehand, prep looks for emerging teams and use cases and for the product areas where recent adoption is highest. The offer is then framed as a natural next step connected to the customer's business outcomes. This approach belongs to the Expansion Conversation entry of the call-types guide, a reference file in the partner-built Common Room plugin's call-prep skill.